Running a microscope, a liquid handler and a robotic arm at the same time is the kind of work that Anthropic says AI agents can do under a shared specification for lab and manufacturing instruments. Expert oversight is still required, because Claude's spatial and physical reasoning has limits, a caution Anthropic gave on Aug 27, 2026 without specifying a model version. The specification that enables this parallel operation is the Model Hardware Standard (MHS), announced that day as a research preview.